**Web searching and Bedrock deployments of Claude Code**

A team planning to run Claude Code through Amazon Bedrock should account for a tool that won't be there. If developers expect Claude Code to search the web with its own search tool, that expectation doesn't hold once Amazon Bedrock is the provider. The tool that Claude Code lacks on Amazon Bedrock is named WebSearch.